One of three AI helpers in a board-game rulebook editor keeps producing odd examples, and the developer has been prefixing every log line with a name to work out which helper did what.

Claude Managed Agents (beta, header `managed-agents-2026-04-01`) already keeps that activity apart. In a multiagent session, each agent works in its own session thread, and the session thread is where you examine that specific agent's activity. To find the misbehaving helper's thread, list the session's threads with the Python SDK:

```python
for thread in client.beta.sessions.threads.list(session.id):
    agent = thread.agent
    label = agent.type if agent.type == "advisor" else agent.name
    print(f"[{label}] {thread.status}")
```

The list may hold more than the three helpers. It includes the primary thread, and a workflow run creates session threads too; those carry a non-null `workflow_run_id`.